**`user_profile_id` path parameter (Claude API, Delete User Profile)**

`user_profile_id` is the path parameter of the Claude API's Delete User Profile endpoint, `DELETE /v1/user_profiles/{user_profile_id}`. Its type is string, and it holds the ID of the user profile to delete. These IDs carry the prefix `uprof_`, as in `uprof_011CZkZCu8hGbp5mYRQgUmz9`. Because it is a path parameter, the value goes into the URL itself, directly after `/v1/user_profiles/`.